"Where is the switch to stop this recording?" asks an engineer who maintains a bakery chain's internal shift-scheduling helper on Claude Platform on AWS. Activity recording began in the team's Claude Console organization after an admin agreed to a beta program's terms, and she has searched the settings for an off toggle.

The recording comes from the Compliance API. It turned on when the organization accepted the terms for Enterprise Frontier Safeguards (EFS), a beta that applies to every request in a workspace where it is turned on. In a Claude Console organization that has EFS, you can't turn the Compliance API off yourself.

Access to EFS isn't self-reversible either. To remove the organization's access, she contacts the Anthropic account team. Other teams at the chain should weigh this before accepting the terms for their own organizations.